`helm upgrade cma-server` moves the server chart of a self-hosted Claude Managed Agents deployment on Kubernetes to the new release. Run it from the top directory of the new release's extracted archive, where your copied server values file, `cma-server-values.yaml`, is located:

```bash
helm upgrade cma-server kubernetes/server/chart --namespace cma-server -f cma-server-values.yaml --wait
```

For a database larger than a few gigabytes, add `--timeout 30m`. That option makes Helm wait for the database migration, which the new release runs before it starts your server.